**A permission error on the call itself**

Farid, an analyst at a solar installer, asks Claude in his team's Slack channel to look at a Cloud Storage bucket. Claude comes back with a permission error from Google's API, and Farid forwards it to his administrator.

With a Claude Tag Google Cloud identity connection, where Claude calls Google using a credential obtained from a short-lived token, a permission error on the API call points to one of two causes. Either the IAM role grant is missing or too narrow, or a VPC Service Controls perimeter refused the call.

The administrator reviews the roles granted on the resource. Reading a bucket's metadata, for example, needs `storage.buckets.get` on that bucket. If the resource's project is inside a perimeter that restricts the API, it needs an ingress rule for that API allowing the service account, or the federated identity when the connection names none.